# How to redeploy the Claude Desktop PKG on Macs with standard user accounts

In a third-party (3P) deployment of Claude Desktop, some Macs ask a standard (non-administrator) user for an administrator's name and password before an update installs. This happens when the app came from a `.pkg` earlier than 7.37095.0, or when it is in `/Applications` from the `.dmg`. Installing the `.pkg` of Claude Desktop 7.37095.0 or later over the existing app lets those users get automatic updates with no administrator prompt.

The job has three steps.

**1. Read the version on offer.** The macOS `.pkg` download link serves the newest version whose rollout has completed. Send it a `GET` request and don't follow the redirect:

```
GET https://claude.ai/api/desktop/darwin/universal/pkg/latest/redirect
```

The version number is in the `Location` header of the response.

**2. Wait for a suitable version.** Continue only when that number is 7.37095.0 or later and is also at least as new as the app on the Mac.

**3. Deploy.** Push the `.pkg` through your MDM (mobile device management) system. Leave the package as it is, without repackaging it, and run the install while Claude Desktop isn't running.

Two situations can still bring up the prompt afterward. On a Mac that several people use, macOS asks the other standard users once an update has installed for one standard user, and asks every standard user once an update has installed for an administrator or an administrator has entered credentials at the prompt. On a Mac with a bootstrap server or the admin console, macOS can ask a user until the app has downloaded that configuration once for them.